# Questions developers ask before trying Agent Skills in the Claude API

**My app needs Claude to produce real Office files and PDFs. Which feature covers that?**

Pre-built Agent Skills. They add specialized expertise to Claude for work such as creating documents, analyzing data and processing files. They are available through the Claude API, so a request can end with a generated PowerPoint presentation.

**Which pre-built Skills does Anthropic offer in the API?**

There are four, each with a short identifier:

| Identifier | Format | Purpose |
|---|---|---|
| `pptx` | PowerPoint | Creating and editing presentations |
| `xlsx` | Excel | Creating and analyzing spreadsheets |
| `docx` | Word | Creating and editing documents |
| `pdf` | PDF | Generating PDF documents |

**Do all four do the same kinds of work?**

Their stated purposes differ. The PowerPoint and Word Skills both create and edit. The Excel Skill creates and analyzes. The PDF Skill generates.

**What if my task depends on knowledge from my own field?**

You can write a custom Skill that carries your domain-specific expertise. The Agent Skills Cookbook has examples of building one, starting at https://platform.claude.com/cookbook/skills-notebooks-01-skills-introduction.

**Do I have to use an SDK to get started?**

No. A client SDK for your language works, and so does the pair of command-line tools `curl` and `jq`.

**What else should I have ready?**

You need a Claude Console account. Sign up at platform.claude.com, or sign in if you already have one. You should also have basic familiarity with making API requests.